An engineering manager opens a Claude Code trace and can see that a Read, a Bash call and a Skill call happened, but not which file was read, which command ran or which skill was used. She assumes her collector is dropping fields.

The collector is probably fine. In Claude Code's OpenTelemetry traces (beta), those details on the `claude_code.tool` span are gated, meaning Claude Code emits them only when an environment variable is set:

```bash
export OTEL_LOG_TOOL_DETAILS=1
```

With `OTEL_LOG_TOOL_DETAILS` set, the span includes `file_path`, the target file for the Read, Edit and Write tools; `full_command`, the command string for the Bash tool; `skill_name` for the Skill tool; and `subagent_type` for the Agent tool or the legacy Task tool. Without the variable, none of these four attributes appear on the span.